`fmt.Print(event.Delta.Text)` can run on every event yielded by the streaming tool runner, a beta feature of the Claude API Go SDK created with `client.Beta.Messages.NewToolRunnerStreaming`. The field is empty unless the event is a text delta, meaning an event that carries a piece of streamed text. Other events print nothing, so the line needs no type check around it.

```go
for events, err := range runner.AllStreaming(ctx) {
    if err != nil { log.Fatal(err) }
    for event, err := range events {
        if err != nil { log.Fatal(err) }
        fmt.Print(event.Delta.Text) // empty unless the event is a text delta
    }
}
```